An agency consultant named Yusuf is writing a short brief for a client who sells bicycles online. The client wants to know exactly which actions become available to Claude once their store data is connected, and Yusuf needs the precise names.

The Polar Analytics plugin for Claude lists 11 tools on its marketplace page:

```
get_context
list_dashboards
get_dashboard_details
list_dimensions
get_dimension_values
get_view_details
get_metrics
get_custom_dimension_details
generate_report
generate_app_report_link
rate_report
```

Sorting by name helps Yusuf summarize them. Two mention dashboards (`list_dashboards`, `get_dashboard_details`), three mention dimensions (`list_dimensions`, `get_dimension_values`, `get_custom_dimension_details`), and three mention reports (`generate_report`, `generate_app_report_link`, `rate_report`). The remaining three are `get_context`, `get_view_details` and `get_metrics`. That accounts for all 11, so he can copy the Polar Analytics list into the brief as it stands.